To learn whether a change to the Anthropic Terraform provider alters its behavior, identical Terraform configurations are put through validate and plan twice. One pass uses a provider built from the change's base (the targeted branch), and the other uses a provider built from its head (the changed code). Since the configurations stay the same, the two builds can be compared directly. The tool in anthropics/terraform-provider-anthropic that builds both versions and runs both passes is tfcompat.